A materials-science lab keeps simulation-planning threads open for months. Some began on Claude Mythos 5, others on Claude Fable 5.1, and the lab's developer has to choose which model continues each one without discarding earlier reasoning.

Two rules cover thinking blocks, the reasoning that code sends back to the Claude API, across these families. First, Claude Fable and Claude Mythos models of the same version read each other's blocks, so Fable 5.1 and Mythos 5.1 can trade a thread. Second, newer versions read older ones: Fable 5.2 and Mythos 5.2 read blocks from 5.1 and 5, and the 5.1 models read blocks from 5.

Moving backward drops the reasoning. That applies from 5.2 to 5.1, and from 5.2 or 5.1 to 5. The request still succeeds, and the model answers without those blocks. A Mythos 5 thread can therefore advance to Fable 5.2 intact.